**So whatever the brief-section-drafter skill produces still needs a licensed attorney before it's filed. Correct?**

Correct. The skill belongs to the litigation-legal plugin in Anthropic's claude-for-legal repository, and the drafting notes it places ahead of the brief section label the output "Draft only — not a filing." The notes explain that filing the section initiates or participates in a proceeding and carries Rule 11 / Rule 3.3 exposure. Before the section goes on the docket, a licensed attorney has to review it, edit it and take professional responsibility for it. The warning closes with the instruction "Do not file unreviewed."